`mtls` and `bearer_file` are the values of `inference.credentials.assertion.auth.type`, a required setting when a self-hosted Claude Managed Agents server uses `inference.credentials.supplier: oauth_exchange` for a model gateway. The setting picks how the server authenticates to the callback that returns signed assertions. `mtls` requires `cert_file`, the path of the server's client certificate, and `key_file`, the path of that certificate's private key. `bearer_file` requires `token_file`, the path of a file containing the bearer token.

```yaml
inference:
  credentials:
    assertion:
      auth:
        type: mtls
        cert_file: /etc/cma/client.crt
        key_file: /etc/cma/client.key
```